**Asked by a UX designer:** We're cutting follow-up questions from our Claude Sonnet 5 coding agent, so users mostly get one message to kick things off. What should that first box encourage them to write?

**Answer:** Prompt them for three things: the task, the intent behind it, and any relevant constraints. When a coding product limits required user interactions, it's important that all of this appears upfront in the first human turn. A well-specified, clear, and accurate description can help Claude Sonnet 5 maximize autonomy and intelligence while minimizing the extra tokens used after user turns. For instance, a user might name the function to refactor, explain that the aim is easier testing, and state that its public interface must not change.